**Carbon Arc MCP Server: just one search tool, right?**

No, the Carbon Arc MCP Server provides ten tools, and three of them have names that begin with `search_`. Its Claude marketplace listing names these tools:

- `data_library`
- `framework_to_insight`
- `get_entities_from_insight`
- `get_filter_options`
- `get_insights_from_entity`
- `ontology`
- `search_docs`
- `search_entities`
- `search_insights`
- `text_to_insight`

Another three names start with `get_`, and two end in `_to_insight`. The remaining pair are `data_library` and `ontology`. Carbon Arc describes the server that offers all ten as a data infrastructure layer giving access to proprietary data.